A developer with an existing Java codebase might want Claude to call tools and wonder which Claude Platform library applies. Calling the Claude API is supported from Java, and so is tool use with annotated classes, which is in beta. Both come from the Java SDK. The one to rule out for now is the Agent SDK, since it is not yet offered for the Java language.